Hiro, an IT manager at a video game studio, has heard that Anthropic can host Claude Desktop settings for companies that use their own inference provider. He wants to start this week and needs to know whom to ask and who on his team can do the setup.

The feature is the Enterprise Admin Console for Claude Desktop 3P deployments, and it begins with a request. Hiro asks the studio's Anthropic representative for the console and names a Primary Owner. Anthropic then creates a Claude Enterprise organization for the deployment and emails an invitation to that named person. Whoever continues the setup needs the Owner or Primary Owner role in the new organization. If Hiro names the studio's technical director as Primary Owner, the invitation goes to her, and Hiro needs the Owner role before he can carry on himself.